**How to add a preflight check for Claude Platform OAuth client assertions in Python**

A client assertion is the JWT that an identity provider issues so that an app can authenticate to `auth.claude.com` in Claude Platform OAuth (beta). The function below tests a decoded header and payload against several of the platform's rules before the assertion is sent. It does not verify the signature.

```python
ALLOWED = {"RS256", "RS384", "RS512", "ES256", "ES384", "ES512",
           "PS256", "PS384", "PS512"}

def preflight(header, claims, signing_keys, audience, max_lifetime=3600):
    assert header["alg"] in ALLOWED
    assert all("kid" in k for k in signing_keys)
    key = next(k for k in signing_keys if k["kid"] == header["kid"])
    assert key.get("alg", header["alg"]) == header["alg"]
    assert {"iss", "sub", "aud", "iat", "exp"} <= claims.keys()
    assert claims["aud"] == audience
    assert claims["exp"] - claims["iat"] <= max_lifetime

claims = {
    "iss": "https://idp.example.com",
    "sub": "workload:prod:claude-integration-backend",
    "aud": "https://auth.claude.com",
    "iat": 1791230000,
    "exp": 1791230300,
}
```

`ALLOWED` holds the nine accepted algorithms, the same list that the Workload Identity Federation reference gives. Anything else is refused, including `HS256`, `HS384`, `HS512` and `none`.

The second assertion inspects every signing key in the JWKS (the provider's key set), not just the one in use, because a single key that lacks a `kid` makes the whole set unusable. The next two lines confirm that the header's `kid` names a key in the set and that any `alg` declared on that key is the signing algorithm.

Pass the Expected audience from the app's Client authentication tab as `audience`. For `max_lifetime`, pass the issuer's maximum lifetime; 3600 seconds reflects the 1-hour default. The sample claims pass that check, since `exp` falls 300 seconds after `iat`, the moment the provider issued the JWT.